Fabio Rapposelli joined Satispay, the Italian payment network, as Chief Technology Officer in 2025. Anthropic's case study describes the engineering team he found as weighted toward earlier-career engineers, working in a codebase with some legacy services that were hard to maintain. Senior review had become the bottleneck, because each review was doing three jobs at once: teaching, acting as a quality gate and transferring context.